After installing a Claude Enterprise MCP tunnel on Helm or Docker Compose, one credential should be revoked. If an attacker got it together with the connect token, which authenticates the tunnel client's outbound connection, they could add their own certificate authority (CA). Anthropic would then trust the attacker's proxy, and your requests, OAuth tokens among them, would be readable. The credential to revoke is the setup token.